# Annotated code: minting one enrollment link with the Anthropic Python SDK

An enrollment link sends an end customer to Anthropic's Verification Portal, where they connect their user profile to their own Anthropic organization. On the Claude API the whole call is short:

```python
client = anthropic.Anthropic()

action_url = client.user_profiles.action_urls.create(
    "uprof_011CZkZCu8hGbp5mYRQgUmz9",
    action={"type": "enroll_end_user"},
)

print(action_url.url)
```

**The first argument** is the user profile ID, which goes into the path of `POST /v1/user_profiles/{id}/action_urls`. That profile has to exist already. It is the same ID you send on each request for this customer, the one that lets Anthropic separate their traffic and restrict or ban them alone.

**The `action` argument** sets `action.type` to `enroll_end_user` in the request body.

**The result** looks like this:

```json
{
  "type": "user_profile_action_url",
  "url": "https://portal.anthropic.com/enroll?enrollment_token=...",
  "expires_at": "2026-03-15T11:00:00Z"
}
```

Treat `url` as opaque. Pulling out `enrollment_token` or assembling your own address is unsafe because the format can change. `expires_at` marks when the link stops working, roughly an hour after creation.

**The `print`** is for illustration. In a product, the URL goes only to the customer it was made for, since whoever holds it can use it, more than once, until it expires. Running the call again yields a fresh link while earlier ones remain valid.

**A `404`** has two possible causes: the ID wasn't found, or link creation isn't enabled for your organization. Rule out a bad ID before anything else.

This method is not the one for Claude Platform on AWS, which uses `POST /v1/user_profiles/{id}/enrollment_url`, and the `action_urls` endpoint is unavailable on Microsoft Foundry.